Sofia's team annotates all its Python code with types. She is writing her own loop around Claude's Messages API for reading chart images, and her message lists are plain, unannotated dicts.

The Anthropic Python SDK provides types for these in `anthropic.types`. The manual tool loop in the Claude Cookbook's zoom tool notebook imports five of them:

```python
from anthropic.types import (
    ContentBlockParam,
    ImageBlockParam,
    MessageParam,
    TextBlockParam,
    ToolResultBlockParam,
)

content: list[ContentBlockParam] = [{"type": "text", "text": question}]
messages: list[MessageParam] = [{"role": "user", "content": content}]
tool_results: list[ToolResultBlockParam] = []
result: list[TextBlockParam | ImageBlockParam] = []
```

In that loop, `content` holds the text and image blocks of the opening user message, and `messages` is the running conversation. `tool_results` collects what goes back after tool calls, and `result` is one zoom call's output. The values stay written as dicts.